**SDK coverage of async tools on the Claude Messages API**

Async tools are available beyond Python in the Claude SDKs for TypeScript, C#, Go, Java, PHP, Ruby and Rust. Each of these seven can express the two things the feature depends on. One is the wait tool (type `wait_20261101`), declared in `tools`. The other is the `status` field of a `tool_result` block, where `"running"` marks a call whose real result will be sent later. The feature concerns slow tool calls in a conversation and is unrelated to async functions in your code, such as Python's `AsyncAnthropic`.